Samuel has started attending the calls of the group rebuilding the Model Context Protocol (MCP) inspection tool. He wants his proposal discussed sooner, disagrees with one design choice and hopes to become a formal member, but he does not know who settles each matter.

The MCP Inspector V2 Working Group (WG) divides this authority. WG Leads autonomously decide meeting logistics and scheduling, as well as proposal prioritization within the group, so Samuel's request for earlier discussion goes to them. They also handle triage and closure of in-scope SEPs (MCP's numbered proposals) autonomously, but with documented rationale. Technical design within scope is decided by WG consensus, which means his design objection belongs before the whole group rather than one lead. WG Member approval rests with WG Member sponsors, so joining depends on sponsorship.